Filing requests, learning new tools, or settling for a DIY look: these were the options for anyone at HubSpot who wanted to build a polished, gated resource for non-technical writers, according to one of the company's AI specialists. Producing the content was not the difficult part, in that account; the infrastructure was. The description comes from Tim B., HubSpot's Principal AI Technical Specialist, who was comparing that earlier process with work in Claude Cowork for a Q&A published by Anthropic.